**`run_team`: starting a fixed N-agent team**

`run_team` is the coroutine that starts the fixed team in the Claude Cookbook's async multi-agent orchestration recipe (Anthropic Python SDK plus `asyncio`). It first registers all names on a `Hub`, the shared message store. Helpers then start as background tasks of `run_agent`, the tool-use loop, each with a system prompt stating its own name and its peers and a first message from the `TASKS` dict. The lead's `run_agent` call is awaited directly afterward, and what it returns is the final answer.

```python
TEAM_SYSTEM = "You are {name}, one of 3 agents working together (peers: {peers})."

hub = Hub()
names = list(TASKS)
for n in names:
    hub.register(n)

helper_tasks = [
    asyncio.create_task(
        run_agent(
            hub,
            n,
            system=TEAM_SYSTEM.format(name=n, peers=[p for p in names if p != n]),
            first_user_turn=TASKS[n],
        )
    )
    for n in names[1:]
]
```